CA fingerprint printing on a Claude Enterprise MCP tunnel install (release 3.0.0 or later) comes in three variants, and the server certificate picks the variant before the deployment type does. An install that runs with your own server certificate always fingerprints the `ca.crt` of the certificate authority (CA) that signed its deployed `tls.crt`, whether it runs on Helm or Docker Compose:

```bash
openssl x509 -in ca.crt -noout -fingerprint -sha256 | cut -d= -f2 | tr -d : | tr A-F a-f
```

Every other install uses the command written for its deployment: the Helm command on Helm, and the Docker Compose command on Docker Compose.